**Q: Claude Code on Bedrock now sits waiting for a long time on some requests. Why, and can I get the old timing back?**

Claude Code 2.1.354 changed the timing for two kinds of Amazon Bedrock requests: those made with betas off, and those made after a failed stream. These requests now wait up to 15 minutes and retry less. The change doesn't apply if the `CLAUDE_CODE_RETRY_WATCHDOG` environment variable is set.

To undo the change, set this environment variable:

```bash
CLAUDE_STREAM_IDLE_TIMEOUT_MS=300000
```

Use exactly that value, 300000, to reverse the 2.1.354 behavior.